Late on a Friday, a licensed agent finishes drafting a quote for a bicycle repair shop in a conversation with Claude. He plans to return to it on Monday and wants to know where the quote is kept and how he can open it again.

Quotes created with the MGT Quoting plugin are saved to the agent's MGT agency account. MGT Quoting is the Claude marketplace plugin that lets licensed agents quote MGT small-business commercial insurance, and using it requires an MGT agency account with quoting access.

Since the quote is stored in that account, the agent can pick it up in the MGT agent portal. On Monday he can go to the portal and find the bicycle shop's quote there. It remains subject to MGT underwriting review, as every quote from the plugin does.